# Eleven spans, three authors: an inventory of a Claude tool runner trace

An application answers a question using the Messages tool runner from the Anthropic SDK, which runs custom tools and sends their results to Claude. Both SDK tracing and Claude API tracing are set up, so one OpenTelemetry trace holds every span. The table lists the spans in start order.

| # | Span | Emitted by | Parent |
|---|---|---|---|
| 1 | `answer_question` | Your code | None |
| 2 | `anthropic.messages.tool_runner` | SDK | 1 |
| 3 | `anthropic.messages.create` (CLIENT) | SDK | 2 |
| 4 | `anthropic.messages.create` (SERVER) | API | 3 |
| 5 | `anthropic.model_request` | API | 4 |
| 6 | `anthropic.tool_use web_search` | API | 4 |
| 7 | `anthropic.model_request` | API | 4 |
| 8 | `anthropic.custom_tool_use get_weather` | SDK | 2 |
| 9 | `anthropic.messages.create` (CLIENT) | SDK | 2 |
| 10 | `anthropic.messages.create` (SERVER) | API | 9 |
| 11 | `anthropic.model_request` | API | 10 |

The application contributes one span, the SDK four and the API six. Rows 2, 3, 8 and 9 depend on SDK tracing and are absent without it.

Rows 6 and 8 are both tool uses with different parents. The API runs web search, so that span belongs to the server span, and a use of an MCP connector tool would be placed there too. The tool runner runs `get_weather`, so its span is a sibling of the two client spans and falls between them in time.

Row 7 is the turning point: in this example the model asks for `get_weather` there, which ends the first request. Rows 9 and 10 are the follow-up request with the tool result, and row 11 is where the final answer is given.